**Which credential can change a tunnel's CAs after setup?**

Someone who can add or revoke certificate authorities on a Claude Enterprise MCP tunnel controls which CAs that tunnel trusts. The holder of a setup token has that power for as long as the token is neither revoked nor expired. Because the deployed stack keeps running and renews its certificates without this credential, there is no reason to leave it active. If you chose the **Setup token** option for certificates, have the setup token revoked as soon as the setup run succeeds.